**How much evidence stands behind a score**

A benchmark percentage carries two hidden quantities: how many attempts produced it and when it was measured. Anthropic's internal agentic-coding benchmark, a set of 370 repository tasks graded by the repositories' tests, illustrates both.

Consider the results for models running alone at `high` effort, effort being the setting that trades cost for intelligence. Claude Opus 5.5's 88.4% draws on five attempts at each task. Claude Fable 5.2's 93.5%, Claude Sonnet 5.5's 77.8%, and the released Claude Fable 5.1's 85.7% each draw on one. The Fable 5.1 figure is 317 solved tasks out of 370, recorded October 7, 2026. The four numbers share a setting but not a sample size.

The imbalance also occurs within one model. Claude Opus 5.5 went from 88.4% at `high` to 91.1% at `xhigh`, and from $1.38 to $4.11 USD per attempt, but the `xhigh` side is one pass over 369 scored tasks, one having failed its setup check. Every Claude Fable 5.2 point is likewise a single pass: 88.9% for $1.05 at `low`, 93.5% for $5.39 at `high`, and a `medium` run against which Opus 5.5 at its default cost under two thirds as much per attempt.

Dates limit a claim in a different way. On August 24 to 25, 2026, a Claude Opus 5 executor consulting a pre-release Claude Fable 5.1 snapshot as advisor ran five attempts per task at $6.21 per attempt. It was the most accurate configuration measured at that time. That ranking describes August, before the September and October runs of Claude Opus 5.5, Claude Sonnet 5.5, and the released Fable 5.1.